**Why one entity fills several rows in the compliance spreadsheet**

A single entity can take up several lines in the spreadsheet produced by Anthropic's claude-for-legal corporate-legal plugin, because the row unit is a filing within a jurisdiction and every jurisdiction × filing type pair gets its own line. Fourteen columns describe each row: Entity Name, Entity Type, State of Formation, Formation Date, Status, Registered Agent, Jurisdiction, Qualification Type, Filing Type, Due Date, Last Filed, Last Fee, Good Standing Confirmed and Notes. This is the CSV export of the entity-compliance skill.